# A letter to a new teammate about slow tools

Welcome aboard. Before you touch our coding agent, which runs on `claude-opus-5-6`, here is why some of its tools use async tools on the Claude Messages API and others don't.

Picture the old behavior. The agent kicks off a long test run, and the user types a quick question a moment later. Nothing happens for minutes, because Claude can neither reply nor do other work until the tests are done. Worse, if it had called a fast tool at the same time as the test run, it wouldn't get that result either until the slow one returned.

The cause is simple counting. An ordinary call gets a single result, and the conversation halts until it arrives. An async call gets more than one: we answer immediately with a `tool_result` block marked `status: "running"`, then send the real outcome later. In between, Claude can call our other tools, keep the user informed, and respond to the next message.

Please don't convert everything. The feature, which is stable, is meant for custom tools that take minutes, so our test runner, our build tool and the job we trigger on another system qualify. Our file reader returns in seconds and keeps its ordinary result, since sending a result later usually costs one more request and response.

Finally, learn how to handle async tool output safely before you build on this. It applies whenever a tool returns text from outside our control, and it matters most for tools that take a risky step. A deploy and a payment are the standard examples, and our agent has a deploy tool.